**Choosing between a copied plugin directory and one used in place**

When a tool on the user's machine generates a Claude Code plugin and prints the path to it, the marketplace maintainer can have Claude Code either take a copy of that directory or load it where it sits. Copying happens unless the entry asks otherwise. The choice is made with `mode` on the entry's `command` plugin source, which accepts `copy` (the default) or `link` (not available on Windows). This entry omits the field, so its directory gets copied:

```json
{
  "name": "formatter",
  "source": {
    "source": "command",
    "command": "my-tool claude-plugin-path"
  }
}
```